**Exercise: predict the version history**

This exercise uses the Python SDK with a Claude Managed Agents memory store (public beta; the SDK sends the `agent-memory-2026-07-22` header). A memory is a text file in the store, and a memory version is an immutable snapshot of it.

**Setup.** Three things happen in order. The host creates a memory, the host renames it, and then an agent edits it.

```python
mem = client.beta.memory_stores.memories.create(
    store.id,
    path="/notes/build.md",
    content="Run the linter first.",
)
client.beta.memory_stores.memories.update(
    mem.id,
    memory_store_id=store.id,
    path="/notes/ci.md",
)
```

For the third step, a session has the store mounted as a directory, and the agent rewrites the file once to read "Run tests first."

**Question 1.** Which `operation` values does this loop print?

```python
for v in client.beta.memory_stores.memory_versions.list(store.id, memory_id=mem.id):
    print(f"{v.id}: {v.operation}")
```

**Answer.** It prints `modified`, `modified`, `created`, with the newest on top. The last line comes from `memories.create` at a new path. The rename counts as `"modified"` because an update to `path`, to `content` or to both gets that value. The agent's write through the mount is also logged as `"modified"`, in the same history as the API calls. A `memories.delete` call would be recorded as `"deleted"`.

**Question 2.** What text does `memories.retrieve` return now?

**Answer.** It returns "Run tests first." That call always serves the current head and never an earlier state.

**Question 3.** How do you read the original sentence?

**Answer.** Copy the `memver_...` ID from the `created` line into `version_id` and fetch that snapshot:

```python
version = client.beta.memory_stores.memory_versions.retrieve(
    version_id, memory_store_id=store.id
)
print(version.content)
```